**Q: I don't sell through Shopify or Square, so there's no store for Claude to pull pictures from. How does canva-creator find my product photos?**

It checks with you before starting. Brand assets are one of the items in the pre-flight check that the canva-creator skill, part of Anthropic's small-business plugin, runs before Stage 1, the posting calendar. When no storefront is connected, the skill tells Claude to confirm one of two things: the path to your product photos on disk, or that your brand kit is live in Canva. Reading titles, image URLs and prices from a product list applies only when a Shopify or Square storefront is connected.